**Mismatched versions that still work**

A request can run one code execution tool version while its tools list the other, and programmatic tool calling on the Claude API still works. For example, a request that uses `code_execution_20260521` satisfies a tool whose definition lists `"code_execution_20260120"`, and the reverse pairing also holds. Logs from either setup show the same thing, because response blocks carry the caller tag `code_execution_20260120` no matter which version was declared. Client code that compares the caller type should check for that string. The interchangeability applies to these two values in the `allowed_callers` field, which lists the contexts that can call a tool.